**Q: I normally set headers by hand. In the Anthropic Python SDK, where does the beta name for turn-scoped system messages go?**

Pass it in the `betas` list on the beta endpoint, `client.beta.messages.create`. Turn-scoped system messages are `role: "system"` entries with `clear_at: "next_user_message"`, and they require the `mid-conversation-system-clear-at-2026-08-21` beta. For Claude Fable 5.1, with `tools` and `messages` as your own lists:

```python
import anthropic
from anthropic.types.beta import (
    BetaMessageParam,
    BetaToolParam,
    BetaToolResultBlockParam,
)

client = anthropic.Anthropic()

response = client.beta.messages.create(
    model="claude-fable-5-1",
    max_tokens=16000,
    betas=["mid-conversation-system-clear-at-2026-08-21"],
    tools=tools,
    messages=messages,
)
```

The three types from `anthropic.types.beta` annotate your data: `list[BetaMessageParam]` for the history, `list[BetaToolParam]` for the tool definitions, and `list[BetaToolResultBlockParam]` for the results you send back.